For a fair look at how Claude's token spend shifts between levels, every request in the test should match the others in all but one argument. Anthropic's Python example does this by fixing three things across its calls: the model `claude-opus-5-6`, the user prompt, and a `max_tokens` of 16000.

```python
client = anthropic.Anthropic()

def ask(prompt, level):
    return client.messages.create(
        model="claude-opus-5-6",
        max_tokens=16000,
        output_config={"effort": level},
        messages=[{"role": "user", "content": prompt}],
    )
```

The function above follows that pattern. The single value left to vary is `effort` in `output_config`, which sets how many tokens Claude spends on a response.